**Where a tool's caveats go when it returns citable results**

Retrieval tools often need to pass along context, for example that a policy page applies to one region only. In the Claude API, appending that remark as its own block in the `tool_result` triggers a validation error whenever the same array contains `search_result` blocks, which are the citable results carrying a source and title. The remark belongs one level deeper, as an additional text block in the `content` array of one of those `search_result` blocks. A side effect is that the remark becomes citable, so Claude's answer can reference it.